**Having a customer's organization pay for Claude API requests**

Some products call the Claude API for their customers and want each customer's Claude organization to pay for that usage. One approval sets this up: the customer approves the developer's OAuth app, and a connection then joins the customer's organization to a user profile, the developer's record for that customer. The approval happens once and is not repeated for each request. The Claude Platform feature that provides this is Linked billing, currently in beta on the Claude API.